**How much more work is a jump from Claude Opus 4.6 than from Claude Opus 4.7? My lead says the Claude Opus 5.6 to-do list is the same either way.**

The lists differ. Among other differences, Messages API code coming from Claude Opus 4.6, Claude Opus 4.5 or Claude Opus 4.1 gets three items that Claude Opus 4.7 and newer starting models skip:

1. Leave room for higher token counts in your limits and estimates. Claude Opus 5.6 costs less per token than Claude Opus 4.6, but identical text can use more tokens.
2. If your requests include images, recheck their costs and any coordinates you work with.
3. Where you force status messages, switch to progress updates.

Budget time for all three in your Claude Opus 4.6 plan.